**Checking, entering, or stopping a Claude Code background session from the shell**

To read what a Claude Code background session has recently output, run `claude logs <id|name>`. To step into its conversation in the terminal you're using, run `claude attach <id|name>`; passing a name to either command needs Claude Code v2.1.290 or later. Stopping the session calls for its short ID, the one printed by `claude --bg`, and the command is `claude stop <id>`, which can also be typed as `claude kill`.